**Writing an honest error banner**

The transcript viewer at a furniture maker shows "This session expired" whenever a session from someone's laptop fails to load. A teammate then sees the banner for a made-up ID and asks whether the wording is right.

It claims too much. The Claude Compliance API returns 404 `Local session not found.` for local sessions, the ones that run on users' machines, without saying why. Four causes share the message:

* The ID is not a session in an organization the key can read, which includes IDs of another parent organization.
* The session never existed.
* Zero data retention is in effect for the session.
* All of the session's activity has aged past the retention period of the organization that ran it.

A neutral banner such as "Transcript unavailable" fits all four. The viewer can confirm the ID against `GET /v1/compliance/apps/sessions/local`.